# Decision guide: which credential should the app use?

Claude Desktop on 3P can reach Google Cloud's Agent Platform (formerly Vertex AI) with a credentials file (`inferenceVertexCredentialsFile`), with in-app Google sign-in (the OAuth client keys), or with a credential helper (`inferenceCredentialHelper`, an executable that prints a bearer token), among other methods. The `inferenceCredentialKind` key matters when these settings overlap or change.

**You have a file and an OAuth client ID configured, and you want Google sign-in.** Leave `inferenceCredentialKind` unset. Sign-in takes precedence over the file, which is ignored, and a multi-credential warning goes to the log. Confirm that `inferenceVertexOAuthClientSecret` accompanies `inferenceVertexOAuthClientId`, since the **Sign in with Google Cloud** page requires both.

**You have both configured, and you want the file.** Give `inferenceCredentialKind` the value `vendor-profile`. Removing the OAuth client keys has the same result.

**You want the file, but check whether the app will take it.** From Claude Desktop 18.57950.2 on, the file is examined before use. A `token_url` or `service_account_impersonation_url` outside Google's own services leads to refusal, and so does a `universe_domain` that isn't `googleapis.com`. The sign of a refusal is failing requests with `This Google credential was refused` in the error's details.

**The file is refused because one of those two URLs names your organization's host.** You can list the host in `CLAUDE_CODE_GOOGLE_CREDENTIAL_HOSTS` within Claude Code managed settings, noting that new managed settings can replace Claude Desktop's policy, including the sandbox. The other route is to configure `inferenceCredentialHelper` in place of the file. On devices where `inferenceCredentialKind` already has a value, switch it to `helper-script`.